**First thing to revise when a custom tool is used poorly**

If an agent in Claude Managed Agents (beta) calls your tool at the wrong moment or fills in its parameters badly, check how much context Claude was given about it. A one-line summary is short of the recommended three to four sentences, and complex tools call for more than that. Explain the tool's function, the situations that suit it and those that don't, the meaning and effect of every parameter, and its caveats or limits. All of this belongs in the tool's `description`, by far the most important factor in tool performance.